Two colleagues at a real-estate startup each want Claude to work with a Model Context Protocol (MCP) server. Lena's server is hosted remotely at a URL, and she only wants its tools. Sam's runs as a process on his laptop, and he also wants its saved prompts and documents. They are unsure whether one approach covers both.

The two cases call for different features. Lena fits the Claude API's `mcp_servers` parameter, which lets Claude connect directly to remote MCP servers. It suits servers that are accessible via URL when only tool support is needed.

Sam fits the MCP helpers in the Anthropic Python SDK, which convert MCP types to Anthropic API types. They are the choice for local MCP servers, prompts, resources, or more control over the MCP connection. He needs Python 3.10+ and `pip install anthropic[mcp]`.